# Briefing: Where Hard-Coded Hook Patterns Fall Short

The hook migration guide in the plugin-dev toolkit (anthropics/claude-plugins-official) examines two Claude Code plugin command hooks, which are hooks that run scripts, and lists what each misses. It then replaces each with a prompt hook, where an LLM weighs criteria written in natural language.

**Bash commands.** A script test such as `[[ "$command" == *"rm -rf"* ]]` recognises that exact text and nothing else. The guide notes that `rm -fr` and `rm -r -f` go undetected, that `dd`, `mkfs` and other dangerous commands are missed, that the check lacks context awareness, and that authors need bash scripting knowledge. For the prompt-hook alternative, the guide claims that it understands intent instead of literal strings, catches all variations and patterns, decides with context in view, and gives a natural language explanation on denial. It is also easy to extend with new criteria and has no script file.

**File writes.** A script that rejects Write calls whose path contains `..` or begins with `/etc/` or `/sys/` depends on hard-coded path patterns. It doesn't understand symlinks, misses edge cases like `/etc` versus `/etc/`, and never looks at the file's content. The replacement matches `"Write|Edit"` and inserts `$TOOL_INPUT.file_path` along with a preview of `$TOOL_INPUT.content` (first 200 chars). The LLM is asked to verify four things and answer 'approve' or 'deny':

1. The target is not a system directory (/etc, /sys, /usr).
2. The target is not credentials (.env, tokens, secrets).
3. There is no path traversal.
4. The content doesn't expose secrets.

By the guide's account, this version takes content into consideration, copes with symlinks and edge cases, and can detect secrets in content.